**Is `order_by` still honored when I page through a memory store with the July beta header?**

*I'm halfway through a long export and want to turn the header on for the remaining pages.*

Neither part of that plan works. The `agent-memory-2026-07-22` beta header, added to Claude Managed Agents on July 2, 2026, changed this call:

```
GET /v1/memory_stores/{memory_store_id}/memories
```

With the header present, the API ignored both `order_by` and `order` and returned memories in a stable order that the server defines. A page cursor, the token that marks your place in the list, is also tied to how it was issued: cursors obtained without the header aren't valid with it. Discard the cursor you are holding and restart the export from the first page when you adopt the header.